**Reading the background mask from a raw Zoom frame**

Not every raw frame in the Zoom Windows Meeting SDK carries a background-removal mask; one is available only when alpha channel mode is on. Frame-handling code in `onRawDataFrameReceived` should therefore branch: use the mask if the pointer is non-null and the length exceeds 0, and fall back to normal processing if not. As the partner-built Zoom plugin's capture guide shows, the `YUVRawDataI420` frame object supplies the pointer through `GetAlphaBuffer()` and the length through `GetAlphaBufferLen()`.

```cpp
char* alphaBuffer = data->GetAlphaBuffer();
unsigned int alphaLen = data->GetAlphaBufferLen();

if (alphaBuffer != nullptr && alphaLen > 0) {
    // Alpha mask is available!
    ProcessWithAlphaMask(data, alphaBuffer, alphaLen);
} else {
    // No alpha data (alpha mode not enabled or not available)
    ProcessNormalFrame(data);
}
```